`spend_limit`, in the response of the Claude API's beta Approve Spend Limit Increase Request endpoint, describes a configured cap on metered spend for one scope and period, and it can be `null`. It has `"type": "spend_limit"` and the fields `id`, `amount`, `auto_raise`, `currency`, `is_enabled`, `period`, `scope`, `created_at` and `updated_at`. The `scope` says what the limit applies to; for a per-user limit it looks like this:

```json
"scope": {
  "type": "user",
  "user_id": "user_01WxYzAbCdEfGhJkMnPqRsTu"
}
```